**Decision guide: rewriting or starting over with MSApps Agents MD Optimizer**

This guide covers when the Claude marketplace plugin MSApps Agents MD Optimizer fits a task. The plugin contains a single skill, `agents-md-optimizer`, which deals with agent-instruction files: the documents, such as CLAUDE.md and AGENTS.md, that give an AI agent its written instructions.

*Is the file one that the skill covers?*
CLAUDE.md and AGENTS.md are both named in the skill's description, along with their local and user-level variants. A user-level version of CLAUDE.md is therefore in scope, as is a local variant of AGENTS.md.

*Does an instruction file already exist, and has it grown bloated?*
In that case the audit path applies. As the marketplace listing describes it, the plugin audits the bloated file and produces a lean rewrite.

*Does the file contain content the plugin is said to flag?*
The listing says the plugin detects anti-patterns, that is, counterproductive habits in how such files are written. Its examples are tutorials, preemptive file preloads, embedded API docs and negative rules. Suppose an AGENTS.md file has API documentation pasted into it and a tutorial further down. Both match examples that the listing names, which makes that file a candidate for an audit.

*Is there no instruction file yet?*
Then the authoring path applies. The `agents-md-optimizer` skill can write a new file from scratch, and the listing says it does so by following the 200-line "recipe book" principle.

*Do the two paths need different components?*
No. Auditing with a lean rewrite and authoring from nothing are both handled by the same skill, the only item listed as included in the plugin.